**I'm generating product blurbs with Claude Haiku 5.5 and want more variety in the wording. Which randomness knob should I turn: `temperature`, `top_p` or `top_k`?**

None of the three. Anthropic's guidance for Claude Haiku 5.5 (`claude-haiku-5-5`) is to omit `temperature`, `top_p`, and `top_k` from the request. The instruction is to leave these sampling parameters out, so picking a different value for one of them does not satisfy it, and neither does swapping one for another.

If your blurb generator was written for another model and still sends any of them, remove those fields before pointing it at Claude Haiku 5.5. For advice on wording prompts for this model, read the guide "Prompting Claude Haiku 5.5", which covers its model-specific prompting patterns.